Free wins and tradeoffs are the two kinds of cost lever on the Claude API, a lever being any change that reduces spend. Free wins lower what a project pays without lowering the quality of the output. Tradeoffs work differently: they exchange cost for intelligence, so the saving comes with a change in what the model can do. Prompt caching is an example of the first kind, and model choice is an example of the second.